**`ConvertYUV420ToRGB` built on libyuv**

`ConvertYUV420ToRGB`, in its libyuv version from the Zoom plugin's Video SDK Linux guide (Anthropic's knowledge-work-plugins repository), has a body of one call to `libyuv::I420ToRGB24`. Each buffer is followed by its stride, the length of one row in that buffer. The Y buffer takes `width`, the U and V buffers each take `width / 2`, and the RGB output takes `width * 3`. The frame's `width` and `height` come last.

```cpp
void ConvertYUV420ToRGB(char* yBuffer, char* uBuffer, char* vBuffer,
                        int width, int height, unsigned char* rgbBuffer) {
    libyuv::I420ToRGB24(
        (const uint8_t*)yBuffer, width,
        (const uint8_t*)uBuffer, width / 2,
        (const uint8_t*)vBuffer, width / 2,
        rgbBuffer, width * 3,
        width, height
    );
}
```